A parent organization on Claude Enterprise may need to look at a plugin marketplace in one of its child organizations. A key can do this if it has the `read:org_audit` or `read:compliance_org_data` scope and was created for all of the parent's linked organizations. The request names the child, using either the organization's UUID or its ID prefixed `org_`, and that child is read in place of the organization the key was created in. On the Claude API's Get Plugin Marketplace endpoint, the value goes in the `organization_id` query parameter.